**Retrospective: the cheap cells two Claude migrations left untested**

Two measured migrations of Claude-powered apps were replayed under the model × effort walk, a search procedure for lowering cost at equal or better eval quality. The walk treats each model tier and effort level pair as a cell. It starts at the highest cost-plausible new-generation tier at low effort, moves down a tier when a cell clears the quality floor, and moves right to higher effort when a cell fails. In both replays it asks about a low-effort cell that the real program skipped.

**Ordinary workload.** Two cells were enough to reach the configuration that eventually won. The starting cell passed, and the next tier down passed at low effort as well. The second pass had a condition: with leftover prompt cruft still in place, that tier failed, and only a re-probe on the cleaned prompt rescued it. The skipped question was whether the tier below that one could also pass. The walk probes it, and the program never did.

**Frontier-hard workload.** Here the incumbent, meaning the passing cell currently held, was the starting tier at medium effort. The walk descends to the mid tier at low effort, which the program never ran although it was projected cheaper than the cells it did run. Its outcome is therefore unknown. If it fails, the walk moves right to the mid tier at medium effort. The program did measure that cell: it cost less than the incumbent and failed badly. The walk ends at that point.